Daniel, an account executive, asks Claude Desktop about a customer's record on Monday morning and finds that the Salesforce connection he used last week no longer works. An email from IT mentions that the company moved off Salesforce's beta over the weekend.

This is expected. The beta's plugin stops working once the admin changes the marketplace entry and the MCP server entry, and each user has to install and connect the new Salesforce plugin.

Daniel opens **Plugins** in Claude Desktop and finds the section that carries the marketplace's name. There he selects the Salesforce plugin and clicks **Add** to install it. He then returns to **Plugins**, clicks **Add** next to **salesforce** under **From your organization**, and signs in to Salesforce in the browser. After that, Claude can work with the organization's Salesforce records through the current hosted MCP server.